**Can Cloverleaf in Claude compare several people at once? How many?**

It can, for two to four people. The Cloverleaf integration for Claude shows the relationship dynamics among a group of that size for a specific situation. The result appears as an interactive card, and the card covers three things: where the people align, where they may clash, and what each person needs. For example, you could ask about yourself and two teammates ahead of a planning meeting and get a card about that situation. The people shown are limited to those you are already allowed to see in Cloverleaf.